Developers writing C# or Go will see `Schedule`, `Expression` and `Timezone` where the Python SDK and JSON use lowercase names. All of them describe when a Claude Managed Agents scheduled deployment (beta) starts sessions. A Friday 8:00 PM run in New York time needs the cron expression `"0 20 * * 5"`, the timezone `"America/New_York"` and the type `"cron"`, with minutes as the finest unit available. These values together form the `schedule` object, shown here in Python:

```python
schedule={
    "type": "cron",
    "expression": "0 20 * * 5",
    "timezone": "America/New_York",
}
```